**Review comments on a credential runbook for an MCP tunnel**

A teammate drafted this runbook for an MCP tunnel, the Claude Platform feature (in research preview) that routes traffic to MCP servers in a private network. The proxy is the tunnel stack component that Anthropic reaches over inner TLS.

```text
1. Click Revoke on the current CA certificate.
2. Upload ca-bundle.pem (CA certificate plus private key).
3. Click Rotate token, which disconnects all live traffic.
4. Click Show token as often as needed; reveals are not logged.
```

**Step 1 comes too early.** A tunnel has room for two active CA certificates so that old and new can overlap. Register the replacement first, redeploy the proxy with the new key pair, and confirm that traffic flows. Only then click **Revoke** on the old row, which stays in the list with a **Revoked** badge.

**Step 2 will be refused.** The Claude Console rejects private-key material and anything other than a `BEGIN CERTIFICATE` block. Under **Certificates** on the tunnel's detail page, click **Add certificate**, supply the certificate as a `.pem`, `.crt`, or `.cer` file of at most 8 kB (chosen or dragged in) or as pasted PEM text, and click **Add certificate** again. The fingerprint and expiry then appear in the list.

**Step 3 misdescribes rotation.** **Rotate token** invalidates the existing tunnel token and issues another, but established cloudflared connections stay up. The step should say: rotate, redeploy with the new value, and let old connections drain.

**Step 4 is wrong about logging.** Each reveal through the eye icon, and each rotation, is written to the organization's Compliance API activity log. After revealing the token, use the copy icon to move it into the stack's secret store.

Changing tokens and certificates requires the organization's admin role.